**Getting an agent to patch a file and leave the rest untouched**

For small and medium changes, Claude Fable 5.1 can be brought in line with how Claude Fable 5 edits files. It takes a short addition at the end of either the first user message or the system prompt, reading: "The number of tokens used to edit files is best minimized, all else being equal. Therefore, when it will not affect the end result, try to surgically edit a file rather than rewrite the entire thing." This wording is Anthropic's targeted-edit instruction.